**Q: I came across something called Guardz while browsing add-ons for Claude. I'm new to all this, so what is it, and what would I use it for?**

Guardz is a plugin listed in the Claude marketplace, at claude.com/marketplace/plugins/guardz. It brings your clients' Guardz security data into Claude, so it suits someone who looks after security for clients and has their data in Guardz. The listing names three jobs for it: prioritizing client security risks, investigating incidents and preparing client updates, all with live Guardz data. Its marketplace page has an "Add to Claude" link for adding the plugin.